An IT lead at an architecture practice is writing a help-desk guide and needs to explain whose name a saved chat in Word is filed under. Some teams sign in with Claude accounts, while another runs the add-in through the firm's own cloud.

Claude for M365 picks the chat history identity by sign-in type. When users sign in with a Claude account, that account is the identity, and this includes deployments managed from the Enterprise Admin Console. Other third-party platform deployments have no Claude account, so the add-in uses the Microsoft Entra ID sign-in that Office already has and takes a one-way hash of the directory object ID. That history key contains nothing about the user in readable form. A given user has the same hash on every device, and usage events include it.